**Q: What is the "Agents that remember" workshop, and where can I find its materials?**

"Agents that remember — Memory stores and Dreaming" is Workshop W3 of Code with Claude 2026, and it runs 45 minutes. Its materials are in the `agents-that-remember` folder of the anthropics/cwc-workshops repository on GitHub, which collects materials from Anthropic-run Code with Claude workshops. The workshop covers memory for a Managed Agent, first through a memory store and then through Dreaming. The folder carries a notice in bold: "Sample code. Not maintained and not accepting contributions." You can clone it and work through the exercises, but it receives no maintenance and the repository does not take contributions.